Owning 50% or more of an entity's outstanding shares is one of three alternative tests used to decide whether legal entities are grouped as a single Contributor to the Anthropic Terraform project. The other two are beneficial ownership of the entity and the power, direct or indirect and by contract or otherwise, to cause its direction or management. Together these tests make up the definition of "control" in the project's Individual Contributor License Agreement (CLA) v2.2.